Ingrid is writing the onboarding checklist for contractors who will use Claude Code with Claude Models on Google Cloud (Anthropic managed). One colleague insists that a workspace identifier is mandatory, while another says his setup runs without one.

Both can be right. `ANTHROPIC_GOOGLE_CLOUD_WORKSPACE_ID` holds the workspace ID for this service, and Claude Code requires it, with one exception that has two conditions. Claude Code must be v2.1.307 or later, and `ANTHROPIC_GOOGLE_CLOUD_BASE_URL`, the variable that overrides the service's endpoint URL, must be set. If either condition is missing, the workspace ID is needed. Ingrid's contractors don't override the endpoint, so her checklist has them add this to `~/.claude/settings.json`:

```json
{
  "env": {
    "ANTHROPIC_GOOGLE_CLOUD_WORKSPACE_ID": "<workspace-id>"
  }
}
```